**Q: How bad was the paperwork problem that DXC was trying to fix with Claude?**

Anthropic's case study on DXC Technology describes submissions and claims arriving by email, fax, paper and phone, which then needed manual rekeying or optical character recognition (OCR). The insurance industry sits on four exabytes of data, and Bill Pieroni, DXC's Global AI, Strategy & Growth Executive, estimated that less than 15% of it is usable. Before Claude, making sense of those documents consumed at least 40 to 50% of expert time in claims operations. Pieroni summed up the effect this way: "Backlogs for claims ran days, exceptions waited, errors compounded."